# Four wrong assumptions about access to Claude in Amazon Bedrock

Claude in Amazon Bedrock serves the Messages API on the `bedrock-mantle` endpoint; `bedrock-runtime` is the other Bedrock endpoint. The first three assumptions concern the IAM Deny policy on `CallWithBearerToken` that blocks `LONG_TERM` bearer tokens, also called long-term Amazon Bedrock API keys.

**"Once the policy exists, nobody can create a long-term token."**
The policy acts on use. It stops calls that carry a long-term token and leaves generation alone. An administrator who also wants to restrict generation needs the separate policies that control it.

**"Attaching it to our existing token user is enough."**
That attachment reaches only the tokens of that one IAM user. Each long-term token made in the Amazon Bedrock console comes with its own newly created IAM user, so tokens generated there later fall outside the policy.

**"An account-wide block must be reapplied whenever a user is added."**
This is untrue when the policy is a service control policy (SCP) on a member account in AWS Organizations. Attached that way, it blocks tokens for every IAM user in the account, new users included.

**"With AWS credentials in place, the `ant` CLI can test `bedrock-mantle`."**
The `ant` command-line tool does not sign requests for `bedrock-mantle`. A test of that endpoint should go through cURL or an Anthropic SDK. The CLI is an option for the `bedrock-runtime` endpoint instead.